**Q: I'd like my linter to run every single time Claude Code saves a file. I figured I'd write a skill telling it to do that. Is that the right approach?**

Use a hook for this. Hooks fire on events, and a file save is one of them, so a hook can run the linter every time Claude saves a file. Skills are request-driven: they activate based on what you ask, which is the wrong trigger for something tied to saves.

In Claude Code, hooks are the right choice over skills for operations that should run on every file save, validation before specific tool calls, and automated side effects of Claude's actions.